**Which controls does Anthropic say matter for governing agents?**

In the on-demand webinar "Secure the Advantage: A CISO's Guide to Agentic AI", Anthropic lists four under the heading "The governance primitives that matter", a primitive being a basic building-block control. They are scoped permissions, egress control, telemetry routing and admin-paced rollout. The session covers what good looks like in practice for these primitives, along with the questions that security leaders should ask their vendors. Its featured speaker is Jason Clinton, Anthropic's Deputy CISO, who looks at which controls count when the system under governance can take actions on its own.